**Requests still running when a tunnel proxy stops**

In a graceful shutdown, the proxy of MCP tunnels on Claude Platform (research preview) gives in-flight requests `30s` unless configured otherwise. Its logs are written at `info` verbosity unless `debug`, `warn` or `error` is chosen. A configuration that doubles the wait and selects warning-level logging looks like this:

```yaml
log_level: warn
shutdown_timeout: 60s
```

The wait is governed by `shutdown_timeout` and the verbosity by `log_level`.